**Images are in our registry now. How does the deployment learn about them?**

*We verified and copied the Claude Enterprise MCP tunnel stack images. One environment runs Docker Compose and another runs Helm. What do I set in each?*

For Docker Compose, set two variables in `.env`: `PROXY_IMAGE` and `TUNNEL_CLIENT_IMAGE`.

For Helm, there are two kinds of change in your chart values. List your pull Secret under `imagePullSecrets`, then set `repository` under both `gateway.image` and `tunnel.client.image`. Set only `repository` there, so that the chart's digests apply; images that you built for a forward proxy are the exception and need `digest` as well. If either install is already running, apply the change after you edit the setting.